An HR business partner at a logistics company notices that the handbook says nothing about working from home, and staff in several states keep asking. She wants a draft that counsel can review. The `policy-drafting` skill in the employment-legal plugin, part of Anthropic's GitHub repository anthropics/claude-for-legal, is built for this request. It drafts an employment policy and adds state supplements wherever the law differs across the company's jurisdictional footprint, meaning the states and countries where it has employees. The skill is meant for requests such as "draft a [topic] policy", "we need a policy on", "update our [topic] policy", or a named policy gap. It takes the topic as its argument, for example 'remote work', 'parental leave' or 'PTO':

```
/policy-drafting remote work
```

The result is a draft for attorney review, not a policy ready to publish.